Stopping crash and error reports from Claude Desktop on third-party (3P) takes a setting, not a Sentry block on the firewall. Starting with version 18.19841.0, the app reports to `claude.ai`, and a rule that blocks Sentry leaves those reports flowing. Older versions still report to Sentry at `sentry.io`, `*.sentry.io`, and `*.ingest.us.sentry.io`, which should remain allowed until all devices have updated. To turn the reports off, an administrator sets `disableEssentialTelemetry` to `true`.